`thinking.display` set to `"summarized"` makes Claude Fable 5.2 return readable summaries of its thinking in Messages API responses. The setting is the `display` key of the request's `thinking` object:

```text
thinking.display = "summarized"
```

Whatever arrives in the response's `thinking` field should be handled as display text only. During a migration from Claude Opus 4.8 or earlier, any code that parses that field needs a check to confirm it uses the contents for display and nothing else.